Four courier brands share a parent organization in Claude Enterprise, each as its own linked organization. A developer building a group-wide search over shared projects gets results from just one brand, although the credential issued last week has the permission that reads projects.

The permission is right, and the place of creation is the thing to check. The scope, `read:compliance_user_data`, is a Compliance API scope. On a new Enterprise Admin API key, Compliance API scopes reach all linked organizations only when the key is created at admin.claude.com.

The developer asks for a new key, created at admin.claude.com, with `read:compliance_user_data` selected. The request goes to the primary owner, because an organization owner can select Compliance API scopes only on a key for their own organization. These scopes also work only while the Compliance API is on.